**`WaitTool20261101.builder()` in the Claude Java SDK**

`WaitTool20261101.builder()` configures the wait tool, which async tools on the Messages API need in `tools` so that Claude can pause until a slow call's result arrives. The limit is written as the long `600L`, and the built tool is wrapped by `ToolUnion.ofWaitTool20261101`. The client and the running result come from builders as well: `ToolResultBlockParam.builder()` takes `.status(ToolResultBlockParam.Status.RUNNING)`.

```java
AnthropicOkHttpClient.builder().fromEnv().maxRetries(10).build();
ToolUnion.ofWaitTool20261101(WaitTool20261101.builder().maxWaitSeconds(600L).build());
```